**What `run_until_finished` returns in Ruby**

`run_until_finished` returns all messages from a tool runner in Anthropic's Ruby SDK, and not just the final one. The runner, a beta helper made with `client.beta.messages.tool_runner`, executes the tools Claude requests and sends back their results. Treat the return value as a collection and iterate over it. `GetWeather` and `CalculateSum` here are `Anthropic::BaseTool` subclasses defined earlier in the program.

```ruby
client = Anthropic::Client.new
# ...
runner = client.beta.messages.tool_runner(
  model: Anthropic::Model::CLAUDE_OPUS_5_6,
  max_tokens: 1024,
  tools: [GetWeather.new, CalculateSum.new],
  messages: [
    {role: "user", content: "What's the weather in Vienna? Also, what's 40 + 2?"}
  ]
)

all_messages = runner.run_until_finished
all_messages.each { |msg| puts msg.content }
```